Picture an environment where Claude, running as claude-opus-4-8, has Anthropic's Excel Skill and a team's own Skill for brand guidelines. A spreadsheet request leads Claude to the first, and a request about brand style leads it to the second. In both cases the rule is the same: the Skill is available, it is relevant, and so it is used automatically. That shared behavior applies equally to pre-built Agent Skills and to custom Skills.